A larger model running at lower effort and a smaller model running at higher effort can be weighed against each other by what each one costs per task. Comparing models on that basis, including that particular matchup, is among the things Anthropic says viewers will learn in its on-demand session on Claude Opus 5.5 and Claude Sonnet 5.5, titled "Building with the Claude 5.5 Family: Choosing the Right Model and Getting More from Every Token."